An accounts payable specialist opens one expense report after another, often unsure why a given item landed in his queue. Anthropic's case study on Brex describes that status quo, in which managers and auditors clicked through numerous reports without clear context for why their action was required. Brex's response is intelligent expense auditing, an AI-first workbench powered by Claude for finance professionals who review expenses. It does three things: it proactively groups related expenses, it flags policy concerns, and it provides explanations with recommended actions. The study says this makes each review more meaningful and efficient. The specialist would see related charges together, and a flagged concern would come with an explanation and a recommended action.